The `Tools` field of `anthropic.MessageNewParams` in the Claude Go SDK holds a slice of `anthropic.ToolUnionParam` values. A custom tool is described by an `anthropic.ToolParam`, which is a different type, so a manual tool loop wraps a pointer to it in the union before making the request.

```go
tools := []anthropic.ToolUnionParam{{OfTool: &addTool}}

resp, err := client.Messages.New(context.Background(), anthropic.MessageNewParams{
    Model:     "claude-opus-5-6",
    MaxTokens: 16000,
    Messages:  messages,
    Tools:     tools,
})
```

Here `addTool` is the `anthropic.ToolParam` built earlier.